**I opened our tunnel in claude.ai to create a connect token, but there's no Connect tokens section at all. Is the page broken?**

The page is telling you that this is a research preview tunnel. Any one of three signs identifies such an MCP tunnel in claude.ai: a missing **Connect tokens** section, a **Beta** badge, or the label **Beta token**.

A research preview tunnel has its own procedure, titled "Upgrading from research preview." Read it before you start the standard Claude Enterprise MCP tunnel setup, in which an Owner creates the tunnel and its tokens and an engineer deploys the tunnel stack. The standard steps rely on the **Connect tokens** section that your tunnel's page lacks.